**Q: Say I choose one of my saved portfolios for the risk analytics. Does Claude refresh it with today's positions first?**

No, because re-keying today's positions would overwrite the point-in-time artifact. The `/pre-meeting` skill in Anthropic's Claude for Financial Advisors plugin has Claude read the chosen portfolio by its id before analyzing it, then analyze its holdings exactly as they stand. The analytics are cited to that portfolio and its date, and it is named in the prep document's Portfolio Review. Claude then reconciles: the "figures computed on" note names every account and position the saved portfolio leaves out, including positions excluded when it was built, so it adds up to the household total. The stress test carries the same caveat.